**Two colleagues quoted me opposite BrowseComp results: one says delegation halves cost, the other says Claude Fable 5 solo is cheaper. Who's right?**

Both are, because they are describing different problem sets from BrowseComp, a benchmark for browsing agents. On 10 selected problems that the model reliably solved, a Claude Fable 5 orchestrator delegating to one Claude Sonnet 5 worker averaged $6.45 USD per run in Anthropic's measurement. Claude Fable 5 alone averaged $11.99 USD, so delegation cost about half as much. The delegated figures carry a measurement band of about 20%.

On the full BrowseComp set, which is harder, the result reversed. Claude Fable 5 alone reached the accuracy of the orchestrator configuration measured on that set at 22% to 30% lower cost.